**Learning about incoming commands and channel connection**

An application built on the Zoom Video SDK for Windows learns of incoming commands through `onCommandReceived(IZoomVideoSDKUser* sender, const zchar_t* strCmd)` and of the command channel's connection outcome through `onCommandChannelConnectResult(bool isSuccess)`. In the example from the Zoom plugin (Anthropic's knowledge-work-plugins repository), each event is passed on to the `CommandHandler` class, where the boolean is saved in `m_connected`. Both methods are overrides in a class that derives from `IZoomVideoSDKDelegate`.

```cpp
void CommandHandler::OnConnectResult(bool success) {
    m_connected = success;
    std::cout << "Command channel " << (success ? "connected" : "failed") << std::endl;
}
```